Gross negligence / recklessness has four baseline elements in the claim-chart skill of Anthropic's claude-for-legal repository: duty of care, an extreme departure from the standard of care, actual and proximate cause, and damages. The template explains that the claim is often relevant to defeat contractual limitations of liability and to support punitive damages. It also cautions that definitions vary meaningfully by jurisdiction, so the list is a baseline to confirm before mapping.